Holders of the admin role in an organization can archive MCP tunnels on Claude Platform, the research preview feature that routes traffic to MCP servers in a private network. The same role covers creating tunnels, rotating the tunnel token and managing certificates in the Claude Console. The developer role is read-only here: it allows viewing the **MCP tunnels** page and each tunnel's details, without the ability to change them, so a developer cannot archive a tunnel.